# Comparing five affirmative defenses in the claim-chart templates

The element templates of the claim-chart skill, in the litigation-legal plugin of Anthropic's claude-for-legal repository, treat affirmative defenses as having elements of their own. The party that raises a defense generally must prove those elements. The templates direct that a defense be mapped like a cause of action, with elements, evidence and a gap list. Five of the baseline defenses compare as follows.

| Defense | Count | Baseline elements |
|---|---|---|
| Statute of limitations | 3 | The applicable limitations period; accrual on a specific date, with any discovery-rule or tolling analysis; a complaint filed after the period ran |
| Laches (equitable) | 2 | Unreasonable delay by the plaintiff in asserting the claim; prejudice to the defendant caused by the delay |
| Unclean hands (equitable) | 3 | Inequitable or wrongful conduct by the plaintiff; conduct directly related to the subject of the claim; prejudice to the defendant |
| Equitable estoppel | 4 | Defendant's conduct or representation; plaintiff's reliance; detrimental change in plaintiff's position; injustice if estoppel is not applied |
| Waiver | 2 | A known right; voluntary relinquishment of it, intentional and with knowledge |

Statute of limitations and laches both concern lateness. The first turns on a period, an accrual date and a filing date, while laches asks whether the delay was unreasonable and whether it prejudiced the defendant. Laches and unclean hands share a prejudice element, but unclean hands looks at wrongful conduct tied directly to the subject of the claim.

The estoppel row follows the template's own party labels, in which the defendant makes the representation and the plaintiff relies on it. Waiver is shorter and lists neither reliance nor prejudice.